"Control" has three alternative meanings in the Anthropic SDK for Rust's Individual Contributor License Agreement v2.2, which uses the term to decide when related legal entities count as a single Contributor. It means (i) the direct or indirect power to cause the direction or management of an entity, whether by contract or otherwise, (ii) ownership of fifty percent (50%) or more of the outstanding shares, or (iii) beneficial ownership of the entity.